The developer of a webinar production tool for Windows wants an on-screen note whenever Zoom's built-in assistant is switched on or off during a call, and asks what other meeting notices the starter code already catches.

The `MeetingServiceEventListener` template, part of the Windows Meeting SDK reference in the partner-built Zoom plugin (Anthropic's knowledge-work-plugins repository), implements four methods besides `onMeetingStatusChanged`. The relevant one reports whether AI Companion was activated or deactivated:

```cpp
void MeetingServiceEventListener::onAICompanionActiveChangeNotice(bool isActive) {
    std::cout << "AI Companion " << (isActive ? "activated" : "deactivated") << std::endl;
}
```

The other three are `onMeetingStatisticsWarningNotification(StatisticsWarningType type)`, which prints the warning type; `onMeetingParameterNotification(const MeetingParameter* param)`, which logs only after an `if (param)` null check; and `onSuspendParticipantsActivities()`, which prints "Participants activities suspended". To show the note, he would swap the console line for his own display code and branch on `isActive`.